**Q: I thought the C# SDK only handed back parsed objects, with no way to reach the raw HTTP response or headers. We use the Foundry client, if that matters.**

That stopped being true in January 2026. Version 12.2.0 of the Anthropic C# SDK (2026-01-14) added support for accessing raw responses, and it specifically added `WithRawResponse` support in the Foundry client, so your setup is covered. The same release added helper functions for raw messages and strong naming.

For headers, version 12.4.0 (2026-02-05) added common response headers to `HttpResponse`. Use 12.2.0 or later if raw responses are all you need, and 12.4.0 or later if you also want those common headers on `HttpResponse`.